**Q: I started Claude Code in a worktree last week and resumed that chat today in my terminal. How would I know if it didn't land back in the worktree?**

Claude Code tells you. A git worktree is a separate working directory with its own files and branch, and when an interactive resume can't return the session to it, you see a message that begins with one of four phrases:

- `Your worktree <path> no longer exists`
- `Could not verify your worktree <path> this time`
- `Did not re-enter your worktree <path>`
- `Could not re-enter your worktree <path>`

The opening words identify the situation: a removed directory, a failed verification, a refusal for safety, or a launch location from which Claude Code couldn't vouch for the worktree. Non-interactive `-p` runs and the Agent SDK use differently worded messages.